When the browser's pop-up blocker stops the sign-in window during Amplitude setup in Claude Tag, the fix has two parts. First, permit pop-ups for claude.ai in the browser. Second, go back to the bottom of the connect form for the **Sign in to Amplitude as Claude** route and retry the click that opens the window, on the button labeled **Sign in with Amplitude**.